An accounting firm is moving to a new office, and Priya, its office manager, has to announce the move on several networks. She needs to know which kind of post each network can receive if she publishes from Claude.

The Claude marketplace listing for the Windsor.ai for Social Media plugin gives the formats network by network. Facebook Pages and LinkedIn company pages take text and photo posts. Threads takes text and image posts. Google Business Profile takes local posts.

Priya could therefore put a photo of the new entrance on the firm's Facebook Page and its LinkedIn company page, send a text or image post to Threads, and publish a local post on the firm's Google Business Profile. The listing refers specifically to Pages on Facebook and company pages on LinkedIn. The plugin carries out the publishing from Claude through Windsor.ai.